**Q: A bunch of colleagues were asked to sign in to Microsoft 365 again in Claude Desktop right after the update to v4.29.0. Is that a bug?**

It is expected. Claude Desktop v4.29.0 (2026-10-27) changed how it stores sign-ins for `managedMcpServers` entries with `server: "microsoft365"`, and users who had already connected had to sign in again once after this update.

The release began keeping each user's saved sign-in per combination of four settings: `tenantId`, `clientId`, `azureCloud` and `continuousAccessEvaluation`. For administrators, this means that changing any one of the four starts users from a fresh sign-in. If you plan to switch the client ID or the tenant on that entry, tell users to expect another sign-in.